An architect named Kenji works at a firm with a Claude Team plan. He wants Claude to sign in to websites with his saved logins during browser tasks, and he asks what has to happen before he can start.

For the 1Password integration for Claude, in beta since its July 16, 2026 announcement, the first step on his plan belongs to someone with a specific role. On Team and Enterprise plans, an Owner or Primary Owner turns the integration on first. Kenji also needs to install and set up the required apps and extensions, and he connects 1Password in Settings > Connectors. The beta runs in Claude Desktop on macOS with Claude in Chrome. Pro and Max users likewise install the apps and extensions and connect 1Password in Settings > Connectors.